**We're adding a new kind of agent and honestly have no idea which hosts it will need. How does the openshell-policy reference help us find out?**

That is the job of the Discover phase in the openshell-policy design from anthropics/claude-quickstarts, which runs Claude Managed Agents tools in NVIDIA OpenShell sandboxes. Discover answers the question "what does this agent need?". It takes place in staging with proposals turned on, so the agent can ask for network rules. The reviewer service `grow` decides each proposal. Afterwards `promote` and `shrink` turn what the sessions used into a diff of the `policy.yaml` belonging to the profile. A person reads that diff and merges it.